A university lab technician is setting up a fresh Windows machine so that students can build a program that joins online lectures, and the project needs a JSON library and an HTTP library that aren't installed yet. The Windows Meeting SDK skill in the Zoom plugin (Anthropic's knowledge-work-plugins repository) lists vcpkg as its tool for dependency management. Its quick start for the Zoom Meeting SDK for Windows clones vcpkg into `C:\vcpkg`, bootstraps it, runs its integrate step, and then installs two packages, jsoncpp and curl, both for `x64-windows`:

```powershell
git clone https://github.com/Microsoft/vcpkg.git C:\vcpkg
cd C:\vcpkg
.\bootstrap-vcpkg.bat
.\vcpkg integrate install

.\vcpkg install jsoncpp:x64-windows
.\vcpkg install curl:x64-windows
```

The location is worth keeping, because the skill's Visual Studio include paths point to folders under `C:\vcpkg\packages`.